**A finished service class with nothing to start it**

Gustavo, a junior developer, wrote a `WeatherService` class with two tool methods, but his project has no `main` method and he is unsure what launches the program.

In the Spring AI Java weather server for the Model Context Protocol (MCP), the entry point is a Spring Boot application class named `McpServerApplication`, annotated with `@SpringBootApplication`:

```java
@SpringBootApplication
public class McpServerApplication {

    public static void main(String[] args) {
        SpringApplication.run(McpServerApplication.class, args);
    }

    @Bean
    public ToolCallbackProvider weatherTools(WeatherService weatherService) {
        return MethodToolCallbackProvider.builder().toolObjects(weatherService).build();
    }
}
```

The `main` method runs the application, and the bean uses `MethodToolCallbackProvider` to convert the `@Tool` methods into callbacks used by the MCP server. Gustavo then builds with `./mvnw clean install`, which generates `mcp-weather-stdio-server-0.0.1-SNAPSHOT.jar` in the `target` folder. He needs Java 17 or higher and Spring Boot 4.1.x or higher.